A flooring installer has two minutes before her next appointment and a job summary on her screen. Which part should she check most carefully so that she doesn't lose money on the quote?

In the proposal-builder skill of Anthropic's Small Business plugin, the answer is the Gaps line. The skill has Claude turn job information into a nine-line structure: Customer, Wants, Scope (clear), Scope (fuzzy), Constraints, Out of scope, Dates, Budget signal and Gaps. The last line looks like this:

```
Gaps:          <what is missing and would change the price>
```

The skill's discovery extraction reference singles it out: "The Gaps line is the one that protects the owner. Everything else describes the job; that line describes what could go wrong." For the installer, a floor area nobody has measured would belong there, because it is missing and would change her price.